**Why not to resend messages after a sandbox fails to start on Bedrock**

A successful response to sending events does not always mean the sandbox came up. In some Managed Agents sessions on Amazon Bedrock (beta API), the Send Events request does not wait for the sandbox and succeeds even when startup fails. Resending is the wrong reaction, because the session keeps the messages it accepted. This behavior applies to sessions that have an `s3_mount` or `s3_object` resource.